Jonas is filling out a five-field form to give his accounting firm's staff Microsoft 365 access in Claude, and he is unsure which boxes he may skip.

The form belongs to the local Microsoft 365 connector in Claude Desktop on 3P. **Tenant ID** takes the Directory (tenant) ID, and **Client ID** takes the Application (client) ID of the Entra app registered for local mode. Both are required.

The other three have defaults or may stay empty. **Azure cloud** is `global` by default, with `us-gov-high` and `us-gov-dod` as the alternatives; a Microsoft 365 GCC tenant stays on `global`. **Access** left empty gives standard read access, or it can list scopes explicitly. **Sensitivity labels** can be empty or list the Microsoft Purview labels to block. For standard read access on `global`, Jonas enters only the two IDs.